**A brief look before parsing the result**

Right after sending a request in which Claude builds a PDF with an Agent Skill, a developer may want a short summary before writing any file-extraction code. Two values serve that purpose: why the response stopped and how many content blocks came back. The object returned by `client.messages.create` in the Claude Python SDK, here called `response`, provides them:

```python
print(response.stop_reason)
print(len(response.content))
```

The reason is read from the `stop_reason` attribute, and the block count is the length of the `content` list.